**The `MCP-Protocol-Version` header**

`MCP-Protocol-Version` is a header that a remote streamable-HTTP MCP server should honor, according to the deployment checklist in the `build-mcp-server` skill of Anthropic's `mcp-server-dev` plugin. The checklist states what honoring it includes: when the version is one that the server does not support, the server returns HTTP status 400. The item reads "`MCP-Protocol-Version` header honored (return 400 for unsupported versions)".